`created_at` in a Claude Managed Agents (beta) webhook payload gives the time the event occurred. The Java and PHP SDKs spell it `createdAt`, and C# and Go spell it `CreatedAt`. Don't read event time from the `webhook-timestamp` header, which is the clock for a delivery attempt. That header is stamped when the attempt is signed and regenerated for each retry, which keeps the SDK's freshness check from rejecting retries.